**Refused or cut-off messages inside succeeded batch results**

A refusal or a truncated reply can arrive from the Claude Message Batches API under the `MessageBatchResult::Succeeded` variant, so that variant alone does not prove the text is a complete answer. Rust code catches these cases with a second check on the message's `stop_reason`, printing the text only for a normal finish. In the Claude API Rust SDK, that normal finish is `Some(StopReason::EndTurn)`.

```rust
match line.result {
    MessageBatchResult::Succeeded(result) => match &result.message.stop_reason {
        Some(StopReason::EndTurn) => println!("[{id}] {}", result.message.text()),
        other => eprintln!("[{id}] Stopped: {other:?}"), // such as refused or cut off
    },
    other => eprintln!("[{id}] {}", other.kind()),
}
```